**Q: Claude for Manufacturing: what has to be in a proposed fix shown on a report page?**

Four things. In the Claude for Manufacturing plugin's artifact style, a correction that a skill will not apply without approval goes in a proposal block, and that block states what was found, what the fix would do, how many records it affects, and what it would change them to. The style guide's illustrative example proposes stripping a `Rev 2` suffix from the part numbers in a quality export, reports that 37 records match once the suffix is gone, and says the revision data would be preserved in a separate column. The same proposal also appears in chat.